**Q: Can someone give me a concrete before-and-after for `strict: true` on a Claude API tool? I understand it in the abstract, but I'd like to see what changes in the arguments.**

Picture a booking system whose function takes `passengers: int`. With an ordinary, non-strict tool definition, the tool call might contain `passengers: "two"`, the count spelled out as a word, or `passengers: "2"`, the digit wrapped in a string. Neither is the integer that the function needs.

Now enable strict tool use, which makes tool inputs follow the tool's JSON Schema, by adding `strict: true` to the definition. The response then contains `passengers: 2`, a real integer. This type safety is guaranteed when the stop reason of the response is `tool_use`.